Notes left at the end of a Claude agent's session can point to a specific test by number, linking plain text to structured data. In this example `progress.txt`, completed fixes come first, then the next step, then a standing caution:

```text
// Progress notes (progress.txt)
Session 3 progress:
- Fixed authentication token validation
- Updated user model to handle edge cases
- Next: investigate user_management test failures (test #2)
- Note: Do not remove tests as this could lead to missing functionality
```

"Test #2" matches the entry `{ "id": 2, "name": "user_management", "status": "failing" }` in the `tests` array of the paired file, `tests.json`. That file also carries the counts `total`, `passing`, `failing` and `not_started`.